Inside the repository of a code-review bot sits a hand-edited config file recording how much text each Claude model accepts and how much it can write. Someone typed in the entry for Claude Sonnet 5.6 (`claude-sonnet-5-6`): a 1M-token context window and 128K tokens of max output. The numbers are right, but every model the team adds means another manual entry, and a typo would make the bot split pull requests at the wrong size.

The Models API on Claude Platform is meant for this job. It lets a developer query a model's limits and capabilities from code, so the bot can ask for that information instead of depending on a table that a person maintains. The reference at https://platform.claude.com/docs/en/api/models/list shows how to make the query. The team can run it when the bot starts and size its review chunks from the result.